**`human_review_not_available` error**

`human_review_not_available` is one of the HTTP 400 error codes of the Claude API's beta Organization API. It signals that human review can't be set as requested on the Workspace, and that the request therefore changed nothing. The error's `message` says what to do instead. Its details object has this shape:

```
details: BetaHumanReviewNotAvailableErrorDetails
  error_code: "human_review_not_available"
```